**Which plugins do the checks in anthropics/claude-plugins-official actually cover?**

They cover the plugin folders that live in the anthropics/claude-plugins-official repository itself. Plugins hosted in other repositories fall outside those checks. Within the repository, every folder in `/plugins`, the directory of internal plugins that Anthropic develops and maintains, is checked on each pull request. Being listed in `marketplace.json` makes no difference to that: a folder in `/plugins` gets checked whether or not the marketplace file lists it. So the scope of the checks follows where a plugin's folder is stored, and a plugin whose files sit in a different repository is not covered.